`custom-connector`, a Claude for Manufacturing skill, requires no connector of its own. It reads whatever the target system exposes, which may be an existing MCP, a documented API, a database view, a Zapier connector, or a scheduled export. What it produces depends on which tier of access the system actually supports: setup instructions, a wrapper, a view definition, a Zap specification, or an export specification.